**I wanted an integration test that reads the payer from the API reply. Possible?**

The reply won't give you that. When a request under Linked billing (Claude Platform OAuth, beta) succeeds, the Claude API sends back an ordinary response with nothing about who paid, so verify the bill in the Claude Console.

The customer's Linked platforms page, open to Admin or Billing members of that organization, shows your app's spend against the cap within about a minute. Your own User profiles page counts a customer-billed request in **Requests** and **Tokens** but leaves it out of **Your spend**. Checking matters because a request that names another linked customer's profile bills that other organization, and no error tells you.